The `client.messages.create` request in Anthropic's Python batch content moderation example for the Claude API passes three arguments:

```python
response = client.messages.create(
    model="claude-haiku-4-5-20251001",
    max_tokens=2048,
    messages=[{"role": "user", "content": assessment_prompt}],
)
```

`model` selects a Haiku model, picked for lower costs. `max_tokens` is set to 2048, an increased limit intended to handle batches. `messages` contains one entry with the `"user"` role, whose content is `assessment_prompt`, the text holding the batch of user messages, the unsafe categories and the output instructions.